An infrastructure engineer upgrades his company's Claude apps gateway. Afterwards, developers say they see more connected tool servers than before, although nobody edited the policies. He wants to find the cause.

The explanation is a change to `policy_mode: layered` in Claude Code 2.1.321. With this mode set on the Claude apps gateway:

```yaml
policy_mode: layered
```

managed MCP servers now add up over every matching policy. That includes a policy written with `match: {}`. A developer who matches several policies is served the managed MCP servers from all of them together. The consequence is that a gateway already on layered mode serves more after the upgrade, with no change to its configuration. To account for what a given developer receives, he lists every policy that matches, `match: {}` included, and adds up their servers.